**Cheat sheet request: which Claude admin API goes with which job? Adoption metrics, rate limits, audit data, enforcement events.**

Each of the four has a dedicated interface on Claude Platform.

* **Adoption metrics:** the Claude Code Analytics API monitors developer productivity and Claude Code adoption.
* **Rate limits:** the Rate Limits API reads the limits configured for your organization and its workspaces, and it sets workspace rate limits.
* **Audit data:** the Compliance API retrieves audit and activity data for your organization. A Console Admin API key (`sk-ant-admin...`) reaches only part of this API, so compare the key types before you build on it.
* **Enforcement events:** organization webhooks let you register endpoints that receive events about enforcement actions on your organization's user profiles.